An explicit yes is required before Claude marks a demand letter as sent or carries out the send mechanics. For a non-lawyer, the question asked is "Have you reviewed this with an attorney?", and it follows a warning that sending creates a record, can trigger statutes and counterclaims, and may waive privileges or constitute admissions. The warning applies when the Role under `## Who's using this` in the plugin config is Non-lawyer. It is part of the `/demand-draft` skill in the litigation-legal plugin of Anthropic's claude-for-legal repository.